**Q: What's actually inside the freee plugin for Claude?**

The "What's included" list on the plugin's claude.com marketplace page shows a skill named `freee-api-skill`. According to its description, this skill works together with two components, `freee-mcp` and `freee-sign-mcp`. The "mcp" in those names refers to MCP, the Model Context Protocol, which the official freee plugin uses to operate the freee API. What `freee-api-skill` supplies is detailed API references and usage guides for a range of freee areas, among them accounting, HR and labor, invoicing, and Sign, which is freee's electronic contracts area.